**Q: Each of our product teams owns its own agent today. If we move to one agent, what does each team own?**

In the model Anthropic described in October 2026 for several teams contributing to a single agent, individual teams shift their ownership from agents to skills and tools. The domain reasoning their agents held can be retrieved from knowledge bases, skills, and MCP (Model Context Protocol) tools. One small central team keeps ownership of the system prompt and of end-to-end quality. That central role includes vetting new skills, tools, and evals before they ship.